**An unexpected line in an unrelated plan**

While preparing a small change for a bus-timetable app, a developer sees `terraform plan` propose something about a federation rule in the staging workspace. Nobody edited that part of the configuration.

The resource is an `anthropic_federation_rule_workspace`, which in the Anthropic Terraform provider enables a federation rule in one additional workspace. Someone disabled the rule in that workspace outside Terraform. The next plan shows such a change, and the next `terraform apply` enables the rule there again.

Before applying, the developer should find out whether the switch-off was deliberate. The Compliance API records the change and who made it. If the rule should stay off in staging, the configuration has to stop declaring that resource.

One exception applies. While the rule's `applies_to_all_workspaces` is `true`, it is enabled in every workspace, and the outside change only edits its `workspace_ids` list.